**Test plan: `thinking` settings on Claude Opus 5.6, Claude Sonnet 5.6 and Claude Opus 5.5**

This plan checks a Python wrapper around the Claude API before release. The wrapper forwards a `thinking` parameter, which controls the reasoning that Claude returns in thinking blocks. Each case runs once against each of the three models named above.

| Case | `thinking` sent | Expected result |
|---|---|---|
| 1 | `{"type": "adaptive"}` | Accepted; adaptive thinking |
| 2 | parameter omitted | Accepted; adaptive thinking, empty thinking text |
| 3 | `{"type": "adaptive", "display": "summarized"}` | Accepted; summarized thinking text |
| 4 | the `disabled` setting | 400 error |
| 5 | `{"type": "enabled", "budget_tokens": N}` | 400 error |

**Cases 1 and 2** should match in mode. Adaptive thinking is the default on Opus 5+ and Sonnet 5+, so asking for it and saying nothing lead to the same place.

**Cases 2 and 3** differ in what a user can read. An omitted `thinking` parameter leaves `display` at its default, which is omitted, and the thinking text is empty. A summary appears only when the request opts in explicitly, as case 3 does.

**Cases 2 and 4** together confirm that these three models have no off switch. Sending `disabled` is rejected, and dropping the parameter still produces adaptive thinking.

**Case 5** guards against an old code path. The `enabled` form with `budget_tokens` belongs to older models. Opus 4.6+, Sonnet 4.6+, Fable and Mythos 5/5.1/5.2 use `{"type": "adaptive"}`, and the three models under test accept nothing other than adaptive. If the wrapper also serves older models, the `enabled` form needs a separate positive test against those, where it is the correct setting.